A dental clinic's scheduling workflow runs Claude Fable 5.2 inside a vendor's agent runner. Receptionists complain of long quiet gaps while it shuffles appointments. The developer can't alter the runner's loop, so inserting nudges partway through a run is impossible.

When the harness can't add a reminder, or the platform has no mid-conversation system messages, the fallback is one sentence in the system prompt:

```text
Every few tool calls, give the user a one-line update on where things stand.
```

In Anthropic's testing with Claude Fable 5.2, this sentence cut most long silent stretches on workflow automation tasks. The client also has to show the updates: those written between tool calls arrive as `thinking` blocks, which are empty at the default `thinking.display` of `"omitted"`. The developer adds the sentence for new conversations only, because changing `system` on a resumed one can return a 400 error.